**How narrow is a remembered "yes" in the sample browser `confirm`? Same site? Same action?**

Narrower than either. In the example for Claude's beta browser toolset, a stored approval is keyed on the member name, the page URL, and the escaped input together, so it covers that exact input on that page alone:

```python
key = (name, page, detail)
if key not in granted and ask_user(question):
    granted.add(key)
return key in granted
```

`granted` is the set of past approvals, and `ask_user()` is your own prompt function. The TypeScript SDK version builds a string key instead: `` `${name} ${page} ${detail}` ``.

Memory applies only to `http` and `https` pages. When the tab has no URL, or uses some other scheme, there is no web origin, and the person is asked on every gated call.